A Claude orchestrator, meaning a frontier model that plans and delegates to cheaper workers, needs bulk to hand off: many independent pieces, ideally too many for one context window. On work larger than any context window it cost about half as much as the frontier model solo, for a lower score. On one dependent chain, or work that fits a single context, it pays for a plan, a handoff and a merge. In every such case measured, the coordinator's model alone at lower effort came out ahead.